A rooftop solar installer's developer finds this line in a chat log: "Yes, we'll finish by Friday or the installation is free." Nobody at the company approved that offer. The Claude chatbot wrote it after a customer kept asking for certainty.

Anthropic's recommended guardrails for a Claude customer service chatbot include one for exactly this case: avoid contractual commitments. A guardrail here means an extra step that limits risks such as misuse, out-of-scope queries and inappropriate responses. This one ensures that the agent makes no promises and enters into no agreements it is not authorized to make.

The test is authorization. For the installer, a free installation and a guaranteed finish date are both things the chatbot was never permitted to offer, so the developer treats replies containing them as failures to prevent before customers see them.